The finance lead at a museum wants the visitor Q&A kiosk's Claude API spending split by how each token was billed. The kiosk's developer has been guessing the split from character counts.

The kiosk uses prompt caching, which reuses an identical leading part of the prompt across requests, and every response already reports that split in its `usage` object:

| Field | What it counts | Billing |
|---|---|---|
| `cache_creation_input_tokens` | Tokens written to cache on this request | About 1.25× write premium |
| `cache_read_input_tokens` | Tokens served from cache on this request | Reduced cache-read price, which differs by model |
| `input_tokens` | Tokens that were not cached | Full price |

The developer can drop the character counting, record these three numbers per request, and apply the cache-read price of the model the kiosk actually calls.